**The `dir` prop on a mod's `Text`**

`dir` is a prop that Claude Code 2.1.300 (October 14, 2026) added to `Text`, the element a Claude Code mod uses to draw text. It exists for right-to-left text. On Windows and in VS Code's terminal, the rows of such a `Text` read in the right-to-left direction and sit flush right. Those two environments are the ones the release named for this rendering.